A data analyst at an insurance company, which uses Claude on an Enterprise plan, wants to try a charting app she has never used. Her plan was to create her account with the app in the same step as linking it to Claude, and she finds she can't do that.

This is a stated limit of signing in to other apps with Claude, the beta feature that lets a user sign in to another app with their Claude account. On Enterprise plans, users can't sign up for an app while they connect it to Claude. The restriction is specific to Enterprise plans; on Team plans, users can sign in on an app's site. When her help desk gets the ticket, the explanation is the plan type rather than a fault in her account.